Before a training session, a help desk lead wants to write down two things for each trainee's computer: which Claude add-ons are already set up, and which ones the agency offers. She sees only a few entries on screen and suspects the lists are cut short.

Both answers are on the **Plugins** page, reached from the sidebar of Claude Desktop for Claude for Government. A plugin is a package that adds capabilities such as skills or slash commands to Claude. **Your plugins** lists the ones the user has installed, and the list below it holds the ones administrators have made available to that user. Selecting **Show all** next to either list displays it in full. On Claude Desktop versions earlier than 19.9903.0, the administrators' plugins are found by selecting **Discover** on that page.